A trial may set out to show that an intervention is better than control, or that it is not worse than control. In Anthropic's clinical-trial-protocol skill (anthropics/healthcare repository), the first aim is called a superiority design and the second a non-inferiority design. The sample size calculation in Step 4 asks the user to pick between them for both continuous and binary endpoints, and it uses superiority by default.